**Troubleshooting schema problems in Claude Agent SDK structured outputs**

Structured outputs let an agent in the Claude Agent SDK return JSON that the SDK validates against a JSON Schema supplied to `query()`. The entries below cover problems that trace back to the schema itself.

**A schema generated by Zod is rejected (TypeScript).** The likely cause is the JSON Schema version. Left to its default, Zod targets draft 2020-12, whereas the SDK works with draft-07 and refuses schemas that declare anything newer. Add the target when converting the Zod schema, called `FeaturePlan` here:

```typescript
const schema = z.toJSONSchema(FeaturePlan, { target: "draft-7" });
```

**The run fails at startup with a schema error.** This is what happens when the schema isn't valid JSON Schema. The error names the problem, so read it and correct that part of the schema.

**The agent returns plain text although a schema was passed.** Check the version. Before v2.1.205, an invalid schema produced no error: it was silently ignored and the agent answered with unstructured text. From v2.1.205 on, the same schema stops the run at startup instead.

**A field marked `"format": "email"` holds something that isn't an email address.** The SDK's validator accepts the `format` keyword as an annotation and does not enforce it. An application that depends on the format has to check the value itself.

**A schema with `format` is ignored on an older version.** Before v2.1.205, any schema containing `format` counted as invalid. Combined with the silent handling of invalid schemas in those versions, a single `format` keyword led to unstructured text.